**Q: What exactly is Chainguard? I saw it in Claude Marketplace.**

Chainguard is a software supply chain security product, and its Claude Marketplace listing carries the label "Powered by Claude." The company calls itself "the trusted source for open source, built for engineers and AI agents." The listing centers on one capability: Chainguard provides a harness in which Mythos hunts for exploitable vulnerabilities in a live build of a customer's application, and Chainguard then writes custom remediation recommendations for the vulnerabilities that can be reproduced. The phrase "trusted source for open source" is Chainguard's description of itself.